With the summer festival over, its organizers no longer need Claude to reach the internal stage-schedule tools. The developer planned simply to switch off the machine, then wondered what that would leave behind.

The link is an MCP tunnel, a Claude Platform feature in research preview that connects Claude to MCP (Model Context Protocol) servers. Decommissioning one takes three steps:

1. Stop the tunnel stack with `helm uninstall mcp-tunnel -n mcp-tunnel` on Helm or `docker compose down` on Docker Compose.
2. Archive the tunnel from the **MCP tunnels** list in the Claude Console. Archiving invalidates the tunnel token and detaches the domain.
3. Remove the stored credentials, which means deleting the Kubernetes Secrets on Helm or the `data/` directory on Docker Compose.

Switching off the machine would skip the last two. Claude Enterprise has its own steps for removing a tunnel.